**We're planning an agent with lots of tools. Can I mark every one of them strict, or is there a cap per tool?**

There are caps, and they're counted across the whole Messages API request, not tool by tool. As of October 2026, strict tool use allows one request to hold at most 20 tools with `strict: true`. Across those strict tools together, the request can have at most 24 optional parameters, and at most 16 parameters that use `anyOf` or a type array.

The last limit includes nullable fields, since a Python field like `str | None` generates that form. Before sending the request, total your strict tools, optional parameters and nullable parameters.